**What does the Examples Pattern look like in practice in the skill-creator reference?**

The output-patterns.md reference of the skill-creator skill in anthropics/financial-services demonstrates the Examples Pattern, meaning input/output pairs placed in a skill, with an instruction for writing commit messages. It gives two pairs. The input "Added user authentication with JWT tokens" maps to:

```
feat(auth): implement JWT-based authentication

Add login endpoint and token validation middleware
```

The input "Fixed bug where dates displayed incorrectly in reports" maps to:

```
fix(reports): correct date formatting in timezone conversion

Use UTC timestamps consistently across report generation
```

After the pairs, the instruction states the rule in words: "Follow this style: type(scope): brief description, then detailed explanation."